**Lecture notes: a streamed Claude message is a sequence of blocks**

A streamed Messages API response is easy to picture as one long string, but a message can hold several content blocks of different types: `text`, `tool_use` and `thinking`. Each block arrives through delta events. A text fragment looks like this:

```sse
event: content_block_delta
data: {"type":"content_block_delta","index":0,"delta":{"type":"text_delta","text":"I'll check"}}
```

Claude's thinking output is streamed with `thinking_delta` and `signature_delta` events. Tool input is JSON, and fine-grained tool streaming is the feature that delivers that JSON without server-side buffering to reduce latency.

Block type matters when a stream is cut off. Tool use blocks and thinking blocks cannot be partially recovered. If the interruption lands inside one, the place to resume streaming is the most recent `text` block. Streams with structured outputs or strict tools are an exception to resuming altogether: discard the partial output and send the request again.

Two best practices follow for error recovery. The first is to rely on the SDK's built-in message accumulation and error handling. The second is to handle content types, keeping in mind that a message may contain multiple blocks and that tool use and thinking blocks can't be recovered in part. In the Python SDK, `get_final_message()` returns the complete message, which you can then read block by block:

```python
import anthropic

client = anthropic.Anthropic()

with client.messages.stream(
    model="claude-opus-5-6",
    max_tokens=1024,
    messages=[{"role": "user", "content": "Hello"}],
) as stream:
    message = stream.get_final_message()

for block in message.content:
    if block.type == "text":
        print(block.text)
```